**Printing Claude's reply once the SDK has run all the tools**

Showing the user an answer takes a short loop, because the finished message arrives as a list of content blocks and not as one string. The program walks that list and prints only the text blocks:

```python
for block in final_message.content:
    if block.type == "text":
        print(block.text)
```

Here `final_message` holds what `.until_done()` returned. That method is chained onto `client.beta.messages.tool_runner()`, the Anthropic Python SDK's beta tool runner, which manages the tool-calling loop on the application's behalf.